**I'm new to this. Does every developer have to turn on telemetry in Claude Code by hand after I set up the Claude apps gateway?**

No. Telemetry is off in the Claude Code CLI by default, but the Claude apps gateway turns it on for connected clients once you set both `telemetry.forward_to` and `listen.public_url` in `gateway.yaml`. It does so by pushing six environment variables through `/managed/settings`:

* `CLAUDE_CODE_ENABLE_TELEMETRY=1`
* `OTEL_METRICS_EXPORTER`
* `OTEL_LOGS_EXPORTER`
* `OTEL_TRACES_EXPORTER`
* `OTEL_EXPORTER_OTLP_ENDPOINT=<public_url>`
* `OTEL_EXPORTER_OTLP_PROTOCOL=http/protobuf`

The three exporter variables are each `otlp` or `none`, depending on whether a destination enables that signal. If you add your own labels with `telemetry.resource_attributes`, the gateway pushes `OTEL_RESOURCE_ATTRIBUTES` as well. Traces need one more variable that isn't pushed, `CLAUDE_CODE_ENHANCED_TELEMETRY_BETA=1`.